`zoomSdk.getMeetingContext()` and `zoomSdk.getUserContext()` are the two Zoom Apps SDK calls that the partner-built Zoom plugin (Anthropic's knowledge-work-plugins repository) demonstrates for the `inMeeting` running context, the meeting sidebar. The first returns fields such as `meetingID` and `meetingTopic`. The second returns `screenName` and `role`, and in a meeting the role is `'host'`, `'coHost'` or `'attendee'`.

```javascript
if (configResponse.runningContext === 'inMeeting') {
  const meeting = await zoomSdk.getMeetingContext();
  console.log('Meeting ID:', meeting.meetingID);
  console.log('Topic:', meeting.meetingTopic);

  const user = await zoomSdk.getUserContext();
  console.log('Name:', user.screenName);
  console.log('Role:', user.role); // 'host' | 'coHost' | 'attendee'
}
```